# Questions and Answers on Completing `autoMode.environment` in Claude Code

Claude Code's auto mode replaces routine permission prompts with a classifier, and `autoMode.environment` is the list that describes your infrastructure to it.

**What does a thorough list include?**
It states your company name and what Claude Code is mainly used for, such as data engineering, infrastructure automation, or software development. It names each GitHub, GitLab, or Bitbucket org your developers push to, the bucket names or prefixes Claude should read from and write to, and internal hostnames like `*.internal.example.com`. It also lists key internal services: CI, artifact registries, internal package indexes, and incident tooling.

**Where do facts that fit no slot go?**
Additional context holds them. Regulated-industry constraints, multi-tenant infrastructure, and compliance requirements belong there when they change what the classifier should consider risky.

**Can the classifier work out what is sensitive from content alone?**
It would be guessing. The Sensitive data locations & audiences entry replaces the guess with named buckets, databases, or paths holding credentials, personal data, regulated data, confidential business data, or similar material, each paired with the audiences allowed to receive it.

**If I make a repository private, can anything be committed to it?**
No. Visibility matters only for confidential material, for which a private repository is an acceptable destination. Secrets, personal data, and entrusted data are never cleared into a repository by making it private. The classifier also declines to count content as a repository's own work when it was ported, repointed, or first read from outside the working repository.

**May Claude post to a public gist or paste site?**
Those services are outside the trust boundary until you name one in the Internal sharing / snippet hosting entry.